**Should old reasoning travel to a different model?**

A music-theory tutor keeps lesson-long conversations with claude-fable-5-1. One turn is refused, and the developer prepares to resend the conversation to a fallback model. The history contains reasoning blocks from the first model, and a helper function already exists to filter history down to plain text.

That helper should stay out of the retry path. Fallback credit, a beta on Claude Platform, lets a retry redeem the token in `stop_details.fallback_credit_token`, and `messages` is one of the fields that must match the refused request. Three block types from earlier turns must stay where they are: `thinking`, `redacted_thinking` and `connector_text`. The API handles them, so the app doesn't have to judge whether the fallback model can use them.

The simplest approach is to store `messages` as sent and reuse that stored copy for the retry.